**Getting Claude to think between tool calls**

An agent runs a tool, returns the result, and sees Claude continue with no new thinking. Under extended thinking on the Claude API (the deprecated `budget_tokens` setting), that is the default: Claude thinks once, as the turn begins. The remedy depends on the model. On Claude Opus 4.6, switch to adaptive thinking, because that model disregards the interleaving beta. On models where interleaving works, send the beta named `interleaved-thinking-2025-05-14`.